**Q: I'm new to analytics agents. What steps does Anthropic's skill have Claude go through when someone asks for a metric?**

Anthropic's warehouse skill skeleton, a placeholder outline of its main data warehouse skill published June 3, 2026, requires a four-step workflow around the semantic layer, its governed catalog of metrics:

1. **Load** the semantic layer. The skeleton leaves a placeholder for how to do this in each runtime, with fallbacks.
2. **Discover** measures and dimensions by searching on keywords, always checking segments (named canonical population filters).
3. **Compile + run**: build the spec, compile it to SQL, and execute it.
4. **Fallback** to raw SQL via the reference docs in `references/*.md`.

The fourth step is conditional. Claude is told to take it only if discovery finds no relevant metric or compilation fails.